How does a byte string get posted as a raw payload after a project upgrades the `anthropic` Python SDK to 1.x? The 0.x habit of handing `bytes` to the `body=` argument is a breaking change in 1.x and has to be rewritten. The working request names the response type from `httpx2`, the maintained fork of `httpx` that 1.x is built on, and carries the bytes in `content=`:

```python
client.post("/v1/example", content=b"raw payload", cast_to=httpx2.Response)
```